**Q: Is it weird to make a Slack channel with nobody in it except me and Claude? Does Claude Tag even work properly like that?**

It works fine. Claude Tag, which is Claude in Slack, treats a channel holding only you and Claude the same way it treats any other channel, so there is no special solo mode to turn on.

A channel like this suits work that doesn't belong in any specific team's channel. A half-formed question fits there, and so does a personal digest or a list of things you said you'd do. For example, you can ask about a rough idea in your own channel instead of posting it in a team channel, since the answer may only matter to you.